`Interrupt` is a hook event that Claude Code, Anthropic's agentic coding tool, added in version 2.1.335. It fires when a turn is interrupted. The event also reports who or what stopped the turn, and it distinguishes three possibilities: a person, another session, or the system.